**We're about to bump the Zoom Meeting SDK version in our macOS app. Does the Zoom plugin for Claude say what to retest?**

It names three feature paths: immersive, share and annotation. The Meeting SDK macOS Guide, which is part of the partner-built Zoom plugin in Anthropic's knowledge-work-plugins GitHub repository, gives this as the third item of its practical guidance: "Validate immersive/share/annotation feature paths after each SDK upgrade." The wording is "each SDK upgrade", so the check is meant to be repeated every time you move to a new version of the Zoom Meeting SDK for macOS, including the bump you are planning now.